Someone reviewing linked accounts in Anthropic's Verification Portal finds a Google Cloud entry under an identifier that nobody entered during linking. This is expected behavior. The linking form takes the project ID, but the portal doesn't list the project under that value afterward. To match the entry to the right Google Cloud project, compare it with the project number.